**Q: Could you show me a complete Claude Approvals classifier that scores how risky a pull request is? I learn best from a full file.**

This definition creates a custom classifier named `change_risk` for Claude Approvals (public beta, Team and Enterprise plans):

```yaml
# .claude/classifiers/change_risk/def.yml
version: 1
description: "How risky is this change to ship?"
model: opus
prompt: |
  Rate how risky this change is to ship.
  high: it touches sign-in, billing or a data migration.
  medium: it changes behavior a user can see.
  low: anything else.
  When two ratings fit, pick the higher.
outputs:
  risk: { type: ordinal, values: [low, medium, high] }
```

The `prompt` spells out what each rating means and breaks ties toward the higher one. `model: opus` has an Opus model answer. The single output, `risk`, lists its `values` from least to most. Rules refer to this classifier as `repo/change_risk`.